A data engineer tests an agent that queries a warehouse, searches documents and then writes an answer. Each run is slow and costly, but his logs give only one total per run, so he cannot tell his manager whether to swap the model or fix the search step.

For multi-turn or tool-using tasks, the audit checklist in the eval-audit-and-sweep skill from Anthropic's "Picking the Right Model" workshop asks for finer records. Token counts, cost and timing should be logged for each model call and for each tool call, in addition to any total for the episode. With only a total, the checklist notes, a slow tool or an expensive retrieval step looks exactly like a slow or expensive model. Per-call records let the engineer assign the time and money to the right part.